# Case study: a blocked redirect in a documentation-browsing agent

A Python agent uses the beta browser toolset of the Anthropic SDK to read vendor manuals. Its custom driver has a request hook, driver code that blocks navigations to sites outside an allowed set.

**The load.** Claude calls `navigate`. The driver returns a `BetaBrowserNavigateResult`, which the SDK renders with the template `Navigated to {url} — {title} (HTTP {status})`.

**The blocks.** Scripts on the page try twice to move the tab elsewhere, and the hook blocks both attempts. The driver records one entry per blocked navigation:

```python
changes.append(anthropic.tools.browser.BetaNavigationRefused())
```

Here `changes` is the driver's own list. The TypeScript form of the entry is `{ type: "navigation_refused" }`.

**The report.** After each call that returns a result, the SDK calls `_browser_state` (`browserState` in TypeScript), whether the call succeeded, failed or was refused. The driver puts what changed since the previous report in `state_changes`: opened tabs, download events, refused navigations and dismissed native dialogs. A successful result ends with a `browser_state` block, and an error result has none.

**What Claude reads.** Refusals and dismissed dialogs aren't API state changes, so they arrive as text outside that block. Both refusals share one line, which doesn't include a URL.

**URLs that do get through.** The `navigate` result URL, tab URLs and download URLs reach Claude as the driver wrote them. The SDK trims their ends, turns line breaks and other control characters into spaces, and cuts each at 4,096 characters. It doesn't parse them, so an embedded username or password, a `file:` path, or the contents of a `data:` URL stay readable.